The `failed` status of a `tool_result` block reports a failed call in an async tool loop on the Claude Messages API, and it is used at two moments. If required input is missing or isn't a string, the loop fails the call right away and starts no work, with content such as `"Missing input: package"`. If the background work raises an error, the failure comes later, with the exception's type and message in `content`. The later case in Python:

```python
{
    "type": "tool_result",
    "tool_use_id": tool_use_id,
    "content": f"{package}: {type(error).__name__}: {error}",
    "status": "failed",
}
```